# Self-check: where does each session's usage land?

These exercises concern Claude Managed Agents (beta) and the usage report of the legacy Usage and Cost API. That report includes session usage, and two grouping fields, `account_id` and `service_account_id`, reveal the account that the usage is reported under.

**1. Tomás starts a session by hand in the Claude Console. Which field identifies it?**
`account_id`. The value is the ID of the member who started the session, here Tomás.

**2. Tomás runs a script with his personal key, which is scoped to a single workspace.**
Again `account_id`. Console starts and single-workspace personal keys are the two cases this field covers.

**3. A backend job authenticates with a workspace key.**
`service_account_id`, holding the ID of an Anthropic-managed service account (`svac_...`). The key itself isn't named, since `api_key_id` is `null` for this usage, as is `account_id`:

| Field | Value for this usage |
| --- | --- |
| `service_account_id` | `svac_...` |
| `api_key_id` | `null` |
| `account_id` | `null` |

**4. A deployment starts the session.**
The result equals case 3: the Anthropic-managed service account, with the other two fields `null`.

**5. How would you locate the usage from cases 3 and 4 on the Console's Usage page?**
Pick the `svac_...` ID in the **Account** filter, or set **Group by** to **API key** and look for the label **Managed Agents**.

**6. A colleague wants figures for one session instead of one account. Does either field help?**
Neither is the right tool. Use the Usage and Cost Analytics API and group by `session_id`; for a per-agent view, group by `agent_id`.